**The secret is intact, yet authentication fails**

A hospitality-linen group's developer gets an authentication error from a logout script and spends an hour checking the secrets vault for a truncated value. The credential is complete and hasn't been deleted. It was created at the group's parent level.

The script calls the Admin API member sign-out (`POST /v1/organizations/users/{user_id}/sign_out`, in beta for Claude Enterprise). This endpoint answers 401 to a key that was created for a parent organization and isn't bound to one organization, exactly as it does to a missing, invalid, or deleted key. A 403 points elsewhere: the key lacks the `write:members` scope.

The remedy here is a key for the member's own organization. A `write:members` key works only in the organization where it was created, so each linked organization needs its own, created by that organization's primary owner.